A corporate treasurer at an exporter wants to know today's USDJPY price, what it costs to cross from buying to selling, and what the three-month forward implies per year.

The `/analyze-fx-carry` command in the LSEG Financial Analytics Plugin, from the GitHub repository anthropics/financial-services, covers this in two consecutive steps. First it tells Claude to call `fx_spot_price` with the currency pair and extract the mid, bid and ask rates along with the bid-ask spread. Next it has Claude call `fx_forward_price` with the pair and the target tenor, which is 3M unless she names another. From that result Claude extracts the forward rate and the forward points, the gap between forward and spot, and computes annualized carry. That annualized figure later becomes the numerator of the command's carry-to-vol ratio.